**Who Claude Approvals waits for on a fork's pull request**

A contributor opens a pull request from a fork, and the **Claude Approvals** check doesn't move forward. The reason can be that Claude Approvals, which tracks the approvals that a repository's policy file asks for, is holding for someone who has write access to the repository. That person is called a maintainer. If you sent the change from a fork and lack write access yourself, the next step can be in a maintainer's hands: vouching for your latest commit, approving the pull request, or both.